The founder of a chemistry-homework app has read about Claude Mythos 5.2 and asks the developer whether the app is missing out on a smarter model. The company has never gone through any verification with Anthropic.

The app is missing nothing in capability. Claude Mythos 5.2 (`claude-mythos-5-2`) is the same model as Claude Fable 5.2. The two match in capabilities, limits, per-token pricing and API behavior, including the history-editing check on earlier turns that is enforced for every account.

What differs is who may call it. Claude Mythos 5.2 is available only to organizations verified through Anthropic's verification programs, such as the Cyber Verification Program. It should be used only when the organization has that access. An unverified company like this one sets the model to `claude-fable-5-2`, which is open to all customers.